Colocation is how Anthropic's data team keeps its analytics skills current. The skill markdown files, which Claude reads on demand, sit in the same repo as the transformation models, so the PR that changes a model also updates the doc describing it. A code-review hook flags any reporting-model change that doesn't touch a skill file. As of the team's June 3, 2026 article, roughly 90% of its data-model PRs included a skill change in the same diff. The team also regularly pruned skill scaffolding as models improved and earlier failure modes stopped applying.